Before choosing a language for a new seat-count script, the founder of a board-game publishing company asks which option will return everybody in the firm's Anthropic organization without extra plumbing. Her first draft is a bash file.

The data comes from the Admin API, the part of Claude Platform that manages an organization's members, invites, workspaces and API keys. Its lists arrive in pages, and eight SDKs can fetch later pages for the caller: Python, TypeScript, C#, Go, Java, PHP (0.55.0 or later), Ruby and Rust. SDK releases from August 26, 2026 on expose the API under `client.beta.organization`. In Python, iterating is enough:

```python
for user in client.beta.organization.users.list(limit=10):
    print(user.email)
```

Bash with curl is the option that costs more work. A request to `GET /v1/organizations/users?limit=10` returns a single page, and the script has to follow the cursor pagination itself to reach the remaining members.